Picking up an interrupted eval hill-climb on a Claude app should take a single screen of reading, whether the reader is the developer or a resumed session. That holds as long as one file is refreshed every round with the current standings and an explanation of which variant leads. Setups without the full report viewer simply open that file, `narrative.md`. Setups that have the full viewer can see it rendered in the NARRATIVE panel.